**No off switch for personal connectors in Claude Tag channels**

Personal connectors in channels, the Claude Tag feature that lets Claude use a member's own claude.ai connectors for that member's requests in Slack, can't be turned off for an organization; no such setting exists. An organization that needs to keep a particular service out of channels entirely manages the connector itself, in the organization's connector settings.